**Memory in client-side refusal fallback: which model, and which history**

Client-side refusal fallback is a beta middleware in the Claude SDKs for Python, TypeScript, C#, Go, Java, PHP, and Ruby. When a Create a Message call through the beta namespace ends with `stop_reason: "refusal"`, the middleware retries on the models in a list that you supply. Two things carry over from one turn to the next: the choice of model and the transcript.

The choice of model lives in `BetaFallbackState`. The object records the position of the list entry that took over, and any request that shares it starts at that entry. Leave it out and every request goes first to the model that you asked for. All SDKs other than Go log a single warning about that. In Python the state wraps the call:

```python
state = BetaFallbackState()
with state:
    ...  # beta Create a Message calls for this conversation
```

Scope decides who moves when a fallback happens. One state per conversation is the basic unit, and a wider scope fits when several requests should change models together.

The state exists only in memory. Another process can resume it only if you stored the index and set it on a new state. Because that index is a position, pairing it with a shorter list raises an error.

The transcript needs less care. A response marks each handover between models with a `fallback` block, and the middleware takes those blocks out before it sends the history, so responses can be saved as received. Thinking blocks in turns that have no `fallback` block go out unchanged, and the API discards the ones that the fallback model can't read. Other blocks in a turn that did fall back are handled differently by each SDK language.